**Default and optional members of the browser toolset entry**

The `browser_toolset_20260801` entry goes in the `tools` array of a Messages API request, with no `name`:

```json
{ "type": "browser_toolset_20260801" }
```

It declares 31 member tools for Claude's browser use tool. Four are disabled by default and appear only once enabled: `javascript_exec`, `file_upload`, `read_console`, and `read_network`. Leave `javascript_exec` and `file_upload` off unless you need them. A call's `input` is exactly the parameters listed for its member, and where `tab_id` is optional it defaults to the active tab.